Getting Claude past generic design defaults usually takes several rounds of prompting, but those rounds can be moved into the instructions that Claude follows on its own. When quality-standard questions and iteration are written in as a process, Claude checks its work against standards and benchmarks, turns down generic options and picks more creative and unique ones. The place to embed that process is a Claude Skill, such as a design Skill for visual outputs.